Say you narrowed what a role may do, or gave an environment a host list of its own, after upgrading self-hosted Claude Managed Agents. A rollback can leave both limits unenforced by the platform, so your identity provider or firewall has to apply them instead. The releases that disregard per-environment host lists and role changes in this way are 0.18.0 and all earlier ones.